To confirm that a Model Context Protocol (MCP) specification feature has actually been deleted from `draft`, and is no longer merely scheduled for removal, an implementer has two records to check. Each removal is written into the changelog file, `changelog.mdx`, under the heading "Removed", and it also appears in `docs/specification/draft/deprecated.mdx`. That second file is known as the deprecated registry, and it covers features that are still Deprecated as well as those already Removed.